**Task status values in MCP SEP-1686**

SEP-1686 (Tasks), a Model Context Protocol proposal created 2025-10-20, gives a task's `status` seven possible values:

- `submitted`: received and queued for execution
- `working`: being processed
- `input_required`: waiting on additional input from the requestor, the party that sent the request
- `completed`: succeeded, with results available
- `failed`: the task lifecycle hit an error
- `cancelled`: cancelled before completion
- `unknown`: terminal fallback when the actual state cannot be determined

The list belongs to the experimental tasks feature of the `2025-11-25` specification, which this SEP records historically.